Checking at runtime that a name has 1 to 100 characters, that an email is well formed, or that an age is a whole number from 0 to 150 is done with chained validators, each able to carry its own error text. In the Node/TypeScript MCP server guide of the mcp-builder skill (anthropics/skills repository), that job goes to Zod, with the fields gathered in `z.object({...})`. The guide applies only to projects already on v1 of `@modelcontextprotocol/sdk`.

```typescript
z.string().min(1, "Name is required").max(100, "Name must not exceed 100 characters")
z.string().email("Invalid email format")
z.number().int("Age must be a whole number").min(0, "Age cannot be negative").max(150, "Age cannot be greater than 150")
```